**Q: I'm new to the Claude API. Is there a call that shows me all the user profiles my organization has?**

Yes. The List User Profiles endpoint, `GET /v1/user_profiles`, lists the user profiles in your organization. It belongs to the beta part of the Claude API. If you send no sorting parameters, the newest profiles come first, because the defaults are `order_by=created_at` and `order=desc`.

```bash
curl https://api.anthropic.com/v1/user_profiles \
    -H 'anthropic-version: 2026-10-21' \
    -H "Authorization: Bearer $ANTHROPIC_API_KEY"
```

Results arrive in pages of up to 20 profiles by default, so one call may not show all of them. Follow the `next_page` cursor in each response until it is `null`.